The credentials from `ant auth login` are not confined to the `ant` CLI. Once a developer has logged in with that command of the `ant` command-line tool, `curl` or any other HTTP client can authenticate Claude API requests with the same login. The client sends the login's access token as a bearer token in the `Authorization` header, and `ant auth print-credentials --access-token` supplies that token. CI is the exception: automated pipelines should authenticate through Workload Identity Federation.